Four things become bound to one Anthropic organization together: an Amazon S3 bucket, the bucket's name, its key, and its roles. A company that runs a second Anthropic organization shouldn't expect to carry any of the four over to that organization's customer-owned storage. The binding, which you should consider permanent, is triggered by the earliest successful attach request in the Admin API, or in the Claude Console by saving a workspace with the bucket selected or creating one with it. Enterprise Frontier Safeguards (EFS, beta) counts that event as the bucket's first use.